Details about how a hook executed in Claude Code are read from the debug log, and there are two ways to reach it. If a session is already running and wasn't launched with a log file flag, run `/debug` to turn logging on and find where the log is written. For a new session, choose the path up front with `--debug-file` and watch the file from a second terminal:

```bash
# terminal 1
claude --debug-file /tmp/claude.log
# terminal 2
tail -f /tmp/claude.log
```